HIPAA readiness, which lets a Claude API organization process protected health information (PHI) through supported features under a signed Business Associate Agreement (BAA), has two properties to plan for before enabling it. It is permanent: after it is on, an administrator has no way to disable it. It is also enforced at the organization level, so it governs the organization as a whole. A team that wants general-purpose API access alongside HIPAA-ready access should set up separate organizations, one for each kind of use.